**Q: I saw there's a fast mode. In a Message Batch request, is setting one parameter all it takes to turn it on?**

That depends on the model. The optional `speed` parameter in a Message Batch request's `params` sets the inference speed mode and takes `"standard"`, `"fast"` or null. The value `"fast"` enables high output-tokens-per-second inference:

```json
"speed": "fast"
```

Some models also require the `fast-mode-2026-02-01` beta header when `speed` is `"fast"`. For those models the parameter alone is not enough, so check whether the model named in your request needs that beta header before you call `POST /v1/messages/batches`.